**Validation of `configs` in the browser toolset**

`configs` holds per-member settings for the Claude API's browser use tool (`browser_toolset_20260801`), where a member is one tool in the set, such as `read_page`. Four mistakes in it cause an `invalid_request_error`:

- A key isn't a member name.
- A member's value contains a field other than `enabled` or `defer_loading`.
- Enabled members have differing `defer_loading` values.
- No member is left enabled.